**Choosing which tool calls run in a resumed turn**

Control over a resumed turn's tool calls on an Anthropic TypeScript SDK message thread (beta) comes from skipping the tool runner. Complete the turn using `send()`, find the calls in `thread.messages`, and answer them in your own code. A runner gives no such choice. On resuming, it executes the turn's earlier calls, which are missing from the message it yields, and a `break` doesn't prevent that. It skips them only if an earlier runner on that thread had them in `deferredToolCalls`, which is the case with `runToolsEagerly`.